**Am I right that Robin (Workplace) lets Claude show more than a list of my reservations, like which desk I usually sit at?**

That's correct. With the Robin (Workplace) integration, Claude can show your upcoming desk bookings, and it can also surface patterns in how you use the office. The two examples in the Robin (Workplace) listing are your usual desk and the days you're normally in. Robin is the workplace platform that manages desks, rooms and hybrid office schedules, and the integration lets you ask Claude about these bookings and habits in plain language.